The bursar of a private music school has one firm rule for the Claude agent that tallies lesson fees owed to freelance tutors: it can never pay anybody. The developer's first draft gave the agent the bank transfer tool, plus a capitalized warning in the prompt not to use it.

Anthropic's guidance for an agent that must never pay settles this through the tool list. Give Claude one tool that requests or queues a payment for a person to release, and provide no tool capable of moving money. The agent then calculates each tutor's amount and queues it, and the bursar releases it.

Anthropic's "Payments, account numbers, and financial records" block still belongs in the system prompt, copied word for word. It tells Claude to prepare requests and leave the release to a person, but it enforces nothing, which is why the transfer tool has to go.